Four separate effects follow from one setting change, so each deserves its own check. Keys lose the ability to read plugins, connectors, and connector requests through Anthropic's Admin API with `read:compliance_org_data`. Claude Enterprise organizations stop capturing local session transcript content. Organizations enrolled in Access Transparency go on recording those events without being able to read them. New activity no longer enters the Activity Feed, while older events remain. The change that causes all four is turning off the Compliance API.